**Q: So on a quiet week, the Watch List in my Business Pulse still says something instead of going blank. Have I got that right?**

You have. The business-pulse output template in Anthropic's Small Business plugin tells Claude to write "No urgent threads detected." explicitly when there is nothing to report, so that the owner knows the check ran. In weeks with something to flag, each Watch List item gives the sender or source followed by a one-line summary of what needs attention. A different rule covers missing data: the template lets a part of the report be omitted only if its connector, the link to an outside tool, returned no data.